An operator added a setting to his cloud-hosted coding agent, saw it work, ran a routine update a day later, and found the setting gone with no warning. He runs a copy of Anthropic's archived Long-Horizon Coding Agent Demo (riv2025-long-horizon-coding-agent-demo), shown at AWS re:Invent 2025.

The demo's onboarding guide describes this trap. The Makefile target `update-runtime-env` calls `update-agent-runtime` with the full environment variable list, replacing all variables on the Bedrock AgentCore runtime. A variable added to the `launch` target but not to `update-runtime-env` silently disappears on the next update. The guide names this as the root cause of issues #5 through #13, where `CLAUDE_CODE_USE_BEDROCK=1`, the setting that selects the Bedrock endpoint, was wiped repeatedly. His fix is to add the variable to both targets, following the guide's rule: "Always keep both targets in sync."